Among its edge cases, the design-space-explore skill in Anthropic's Claude for Manufacturing plugin names a base model that isn't properly parametric as "the most likely real-world blocker." A parametric model is built from driving dimensions, so that changing one regenerates the geometry. Claude is to detect and report the problem before generating anything. The skill also has Claude detect external references or in-context relationships in the model and warn before generating, because variant generation can break them.